A wind farm operator's maintenance agent runs diagnostic scripts. Its developer wrapped each shell call in a different exception handler and still cannot tell afterward which commands ran.

Anthropic's orchestration mode example for the Claude API (Python) uses one convention. Its handler for the `bash_20250124` tool returns a pair, `(output, is_error)`, and reports failures through that flag rather than by raising. The flag is True in three cases:

- The command outlasts `BASH_TIMEOUT_SECONDS` (60), and the output reads "command timed out after 60s".
- The exit code is nonzero, and the output begins with "(exit code N)".
- `command` is missing, empty or not a string, and the output reads "bash error: no command was provided."

For the record of activity, the handler logs each command before executing it, unsandboxed:

```python
print(f"[bash] {command}", file=sys.stderr)
```

A script that hangs therefore appears in the log before its timeout fires.